A task that fails its cheap first attempt and then runs again takes double the wall-clock time, and whatever checker flagged the failure has a cost of its own. Both belong in the estimate for a Claude API workload that starts everything at low effort (`output_config.effort`, where supported) and escalates only what fails. That approach, re-running failures at higher effort, earns its place by lowering spend. A team hoping for better quality from it has the wrong goal, because the purpose is the saving and not the lift.